Suppose a Slack channel and its workspace each hold a credential for the same host. In that channel, Claude Tag acts with the channel's credential, and the workspace's is not tried as a backup. This is the narrowest-scope rule: the most specific level wins, with no fallback upward. Admins who want the Claude's access table to map each host to exactly one credential, which helps both them and security reviewers, should keep to one credential per host per scope.